Claude Mythos 5.2's platform coverage consists of the Claude API and Claude Models on Google Cloud (Anthropic managed), and only verified organizations can use the model. For any other platform, check the Claude Mythos 5.2 docs page before planning a deployment. Claude Platform on AWS is not among the platforms the docs list for it, and the earlier Claude Mythos 5.1 is not offered on Claude Platform on AWS.